# The `/pdf-viewer:open` command: purpose and first steps

The PDF Viewer plugin, published in Anthropic's GitHub repository anthropics/knowledge-work-plugins, lets a user view, annotate and sign PDFs in a live interactive viewer. Its command for displaying a document is `/pdf-viewer:open`, defined in the file `pdf-viewer/commands/open.md`. That file begins with front matter that describes the command and hints at its argument:

```yaml
---
description: Open a PDF in the interactive viewer
argument-hint: "[path-or-url]"
---
```

The argument `[path-or-url]` is optional, and whether the user supplies it decides which tool Claude is told to call first. Given a URL or a file path, Claude is to pass it to `display_pdf`, the tool that puts the document in the viewer. Given nothing, Claude is to call `list_pdfs` first, so that the user can see which documents are available.

The command exists for one kind of need: the user wants to see the document, not just extract its text. Its instructions also say what to do in the opposite case. When a user asks only for a summary or for text extraction, Claude is told not to open the viewer at all and to use its native Read tool on the PDF path instead. The reason given is that the viewer is for interactive, visual workflows. The plugin's README makes the same point and adds that Claude can read PDF files natively, which it describes as faster for pure ingestion.